# The dual-write architecture of Agent SDK session stores

The Claude Agent SDK runs Claude Code as a subprocess, and that subprocess records the session transcript. Attaching a session store, an adapter that implements the `SessionStore` interface over your own backend, adds a second destination. The order is fixed: the subprocess writes each transcript entry to local disk first, and the SDK afterwards forwards the entries to the store's `append()` method. The store is therefore a mirror of the local writes.

## Which copy survives

How a run started determines what remains when it ends.

| How the run started | Local transcript | Store |
| :- | :- | :- |
| Fresh session | Stays under your config directory | Receives a copy |
| Resume when the store has nothing for the session | Stays under your config directory | Receives a copy |
| Resumed from the store | Deleted at run end | Holds the only durable copy |

## Options that conflict with the mirror

Two options cannot be used alongside a store, and the SDK throws at startup if you pass either with one.

The first is `persistSession: false`, which exists in the TypeScript SDK only; the Python SDK has no equivalent. It switches off the local writes, and those writes are what the mirror is built from.

The second is file checkpointing, named `enableFileCheckpointing` in TypeScript and `enable_file_checkpointing` in Python. Its file backups go straight to local disk, and the SDK doesn't mirror them to the store.